The Claude Academy course "AI Fluency: Framework and Foundations" suggests four conversation starters for discussing its material with Claude. A learner can ask how the 4D competencies (Delegation, Description, Discernment, and Diligence) might apply to their degree program or job. Another option is exploring how the AI Fluency Framework might evolve as AI capabilities advance. The learner can also ask Claude to help identify which competencies they seem to understand well and which need further development. The fourth starter shares an exercise done in the course and analyzes it to improve the learner's competencies.